Six tools on the Mollie plugin page in the Claude marketplace concern balances, settlements and invoices. Five have names that begin with Get: `GetBalance`, `GetBalanceReport`, `GetNextSettlement`, `GetOpenSettlement` and `GetInvoice`. The sixth, `CreateSalesInvoice`, begins with Create. They are part of the Mollie MCP server, which the listing says makes the Mollie API a toolkit for AI agents.